Two Anthropic GitHub repositories divide example code by its form: notebook demos stay in claude-cookbooks, and runnable apps go in claude-quickstarts. That split decided where the bridge between Linear and Claude Managed Agents, Anthropic's hosted agent runtime, would live. Since the bridge is an app that you run and not a notebook, the Linear × Claude Managed Agents example was moved from claude-cookbooks into claude-quickstarts.